**Q: My Windows laptop only has the older PowerShell 5.1. Will Claude Code work with it, and do I lose Bash if the PowerShell tool is on?**

PowerShell 5.1 works. On Windows, Claude Code auto-detects `pwsh.exe`, the executable for PowerShell 7+, and falls back to `powershell.exe` for PowerShell 5.1.

You also keep Bash, provided Git Bash is installed. Once the PowerShell tool (the tool that lets Claude run PowerShell commands natively) is enabled, Claude treats PowerShell as the primary shell. The Bash tool remains available next to it for POSIX scripts on machines that have Git Bash.